Someone parsing a Claude Enterprise organization's per-user analytics for web search or connector file counts should look at the top level of the row, not within `chat_metrics` or another product object. That is where `web_search_count`, `connector_file_upload_count` and `connector_file_download_count` are found, along with `distinct_user_count` and `claude_apps_tagged_request_count`. Rows of this shape fill the `data` array returned to a `read:analytics` key by `GET /v1/organizations/analytics/users`, which the Claude API calls List User Activity.